A product manager at a project-tracking company hears from customers who use several different AI assistants. Each group wants the product available in their assistant of choice, and the roadmap has room for one integration.

One is enough under the Model Context Protocol (MCP). Companies like Notion, Figma or Asana build a single MCP server, the component that makes a product's tools and data available to AI. That server works with any compatible AI assistant, meaning any assistant that has implemented an MCP client. Developers therefore need only one integration for all AI connections. Since MCP is an open standard, servers published by developers or companies are compatible with any MCP client, so the manager's team does not need to build per assistant.